Ctrl+B, Ctrl+A and Ctrl+Z are shortcuts that may conflict with the terminal environment Claude Code runs in. Ctrl+B is the prefix key of the tmux terminal multiplexer, and pressing it twice sends it through. Ctrl+A is the prefix key of GNU screen, another multiplexer. Ctrl+Z is the Unix process suspend key, associated with the SIGTSTP signal. These conflicts are worth checking before assigning any of the three in `~/.claude/keybindings.json`.